Tomás is a freelance developer who builds a booking app for a chain of yoga studios, and he hosts it on Microsoft Azure. He writes most of his code in Claude Code, and he is tired of switching to another window whenever he needs to check on the running app or push out a new piece of infrastructure.

The Azure Skills plugin, from the Claude plugin marketplace, addresses this. According to its marketplace listing, it lets users "Manage your Azure infrastructure, monitor applications, and deploy resources directly from Claude Code." For Tomás, that covers the three jobs that pull him away: looking after the infrastructure, watching the application and deploying resources. The listing describes the plugin as a Microsoft Azure MCP integration, and he can find it at claude.com/marketplace/plugins/azure-skills.